**What zero data retention doesn't reach when a URL is requested**

The site on the other end of a request sets its own retention policy, and it might keep the URL and request metadata even when your organization has zero data retention (ZDR) with Anthropic. On Anthropic's side, ZDR eligibility (Legacy, or the beta Enterprise Frontier Safeguards form) depends on the version: from `web_fetch_20260209` on, you must set `"allowed_callers": ["direct"]` to switch off dynamic filtering. That field doesn't produce HIPAA eligibility, which no version has. All of this describes the web fetch tool (`web_fetch`) on Claude's `/v1/messages` endpoint.